The Plugins page is a single location in Claude where a user can find, add and manage three kinds of additions: skills, connectors and plugins. It is offered both on the web and in the Claude desktop app. The claude.com changelog describes it as "one place to find, add, and manage what you add to Claude," and announced it as starting to roll out to Team plans, with Enterprise plans following.